Connecting Claude Code to a database or API, looking up library and SDK documentation, automating or testing a browser, integrating team tools like GitHub, Linear and Slack, and managing cloud infrastructure all lead to the same type of automation. For each of these needs, the decision framework in claude-automation-recommender says to recommend an MCP server. That skill, found in the claude-code-setup plugin of anthropics/claude-plugins-official, describes MCP servers as external tool integrations.